**Can I copy `customer-bucket-setup.tf` from Anthropic's docs and run it? And will it catch my typos?**

Don't run that copy. It is for review only, with `o-xxxxxxxxxx` standing in for Anthropic's AWS organization ID. For a customer-held S3 bucket with Enterprise Frontier Safeguards (EFS) on Claude Platform, the customer runs only the file that comes from the Claude Console.

As for typos, two preconditions stop an apply with nothing changed. One sits on the bucket and fires when the AWS provider's region differs from the `region` variable. The other sits on the bucket policy and fires when `organization_id` or `user_profile_id` differs from the values that the directory kept from an earlier apply. That second check compares against earlier values, so copy the ids exactly the first time.